**Lab notebook: one eval from first audit to final confirmation**

These entries follow an imaginary developer evaluating a Claude-powered recipe assistant. All figures are illustrative.

**Monday morning.** Runner and grader are built, and a pilot (trial run) of 8 cases took 4 minutes. Before any paid full pass I ran the audit, which needs only minutes and catches most wiring bugs: an oracle (reference answers) and a null (empty output) through the whole pipeline, bad answers to the model judge, a forced API error, and the noise comparison.

**Monday noon.** The noise comparison puts the pilot's noise floor, the chance movement in scores, beside the gain we hope the new prompt brings. Both numbers went to Ines, who owns the app, before any spending on a full run.

**Monday afternoon.** Sent the summary: "80 cases × 2 reps on `<model>`, ~40 minutes." Reps are repetitions per case; the 40 is pilot time scaled by N/M, 4 × 80/8. Ines asked about cost, so I wrote a cost formula. She accepted it for the baseline and asked for cheaper rounds.

**Tuesday.** Trimmed to the 20 most discriminating cases for the improvement rounds. The case count changed, so I presented a new estimate. The approved counts are the ones I run.

**Wednesday.** Ran the full 80 once on the baseline, then overwrote the projected cost with the measured cost in my notes. Rounds use only the 20.

**Friday.** Ran the full 80 once on the winning prompt to confirm. The comparison is full baseline against full winner. The 20-case scores describe another population and stay out of it.